For a request like "Find last quarter's board deck in my Drive and summarize what changed since," Claude fetches the material itself partway through the task, provided Google Drive has been connected. The same holds for other linked apps, including Gmail, Slack, and Microsoft 365, in the new Claude experience that combines chat and Claude Cowork. The place to set up these connections is Customize > Connectors.